**Q: I thought the whole point of Claude Code's background service was that it keeps going on its own. On Windows mine quits as soon as I close the terminal window. Why?**

That symptom tells you Claude Code started the service without PowerShell. On Windows, launching the background service (the process that hosts background sessions) through PowerShell is what lets it survive a closed terminal. When neither PowerShell 7 nor Windows PowerShell 5.1 can run, Claude Code starts the service directly instead.

You have two ways to fix it: install PowerShell 7, or ask your administrator to unblock PowerShell. After either change, the background service can outlive the terminal.